# Anatomy of a Zoom Team Chat Message Card

The Zoom plugin for Claude, found under `partner-built/zoom-plugin` in Anthropic's `anthropics/knowledge-work-plugins` GitHub repository, helps with planning, building and debugging Zoom integrations. One of its skills, `team-chat`, includes a concept file, `concepts/message-structure.md`, on how messages in Zoom's Chatbot API are put together. As that file describes them, chatbot messages use a card-like JSON structure, and these structures are often called "message cards".

A message card divides into two parts, both nested under a key named `content`. The first, `content.head`, carries the card's title and may also carry a subhead, which is optional. The second, `content.body`, is an array, and its elements are called blocks.

The skill names four kinds of block for the body, each suited to one kind of material:

- A `message` block holds text.
- A `fields` block holds rows of keys and values.
- An `actions` block holds buttons.
- An `attachments` block holds images or links.

Reading a card therefore comes down to two questions. What does the head say the card is about, and which blocks make up the body? A card's title belongs in `content.head`, while its text, key/value rows, buttons, images and links belong in the blocks of `content.body`.

This outline is the high-level shape only. For individual components, the `team-chat` skill points to its component reference, which the concept file links as `../references/message-cards.md`.